**Runbook: periodic inventory of memory stores in Claude Managed Agents**

Use this procedure when a workspace has accumulated memory stores, the containers of persistent memory in Claude Managed Agents (beta), and some are no longer needed. Every request below needs an API key, an `anthropic-version` header such as `2026-10-21`, and `anthropic-beta: agent-memory-2026-07-22`. Do not add `managed-agents-2026-04-01` as well, because the pair returns a 400.

1. **Collect candidates.** Call `GET /v1/memory_stores` (ListMemoryStores). Set `created_at_lte` to find stores created up to a cutoff, and add `created_at_gte` to bound the window from below. The `include_archived` filter governs whether archived stores are part of the listing.
2. **Inspect each one.** `GET /v1/memory_stores/{memory_store_id}` (GetMemoryStore) returns the store's details.
3. **Correct stores that stay.** Send `POST` to the same URL (UpdateMemoryStore).
4. **Freeze stores that must remain readable.** Call `POST /v1/memory_stores/{memory_store_id}/archive` (ArchiveMemoryStore).
5. **Remove stores that nobody needs.** Send `DELETE /v1/memory_stores/{memory_store_id}` (DeleteMemoryStore).

**Check before step 4.** Archiving is one-way, since no unarchive operation exists. Confirm that no job still creates sessions with the store and that nothing still needs to write to it. After archiving, the store behaves as follows:

- Attaching it to a new session is not possible.
- Writing to it is not possible.
- Reads through the API continue to work.
- Deletes continue to work.
- Redaction, which clears the content of a stored memory version, continues to work.